**`fe80::` addresses in the `NODE` value**

In `egress-check.sh`, the egress check script for self-hosted Claude Code runners using the self-hosted Agent Proxy (public beta), `NODE` lists the node or host addresses to probe from a pod or container. Every `fe80::` address in that list needs `%` and the interface name of the pod or container appended:

```bash
NODE='10.0.0.5 fd00::5 fe80::1%eth0 10250'
```

No other kind of address takes an interface suffix. The named interface must also exist where the script runs. Breaking either rule stops the script with exit status 2.